**Q: New to Mailchimp here. I want a welcome series, and later something to win back subscribers who have gone quiet. Can the Mailchimp Skills – Automations.app plugin help me map that out?**

Use `mailchimp-automation-flows`, a skill in the Mailchimp Skills – Automations.app plugin listed in the Claude marketplace. It plans Mailchimp Marketing Automation Flows for four kinds of messages: welcome, onboarding, re-engagement and lifecycle. Your welcome series falls under the first kind and the win-back messages fall under re-engagement. The plans come with clear timing, branches and exit rules, so they set out when messages go, where a flow splits and when a contact leaves it.